# Design note: delivering provider settings to two teams in Claude Desktop on 3P

**Situation.** One team uses Claude Desktop on 3P (third-party) with Claude Models on Google Cloud (Anthropic managed). A second team uses Azure AI Foundry with an API key. The goal is for settings to apply without approval prompts.

**Google Cloud team.** `inferenceAnthropicGoogleCloudProjectId` ("Google Cloud project ID") identifies the Google Cloud project that is subscribed to the service. Billing is a separate setting: `inferenceAnthropicGoogleCloudWorkspaceId` ("Claude workspace ID") names the workspace that usage is billed to, and an administrator finds the ID in the Claude Console under Settings > Workspaces. Both are strings available since version 19.9903.0.

**Foundry team.** `inferenceFoundryApiKey`, a string available since version 1.2581.0, carries the API key for Azure AI Foundry inference. The Admin Console does not offer this key, which rules out that route for it.

**Approval constraint.** Seven provider keys relevant here or nearby are labeled "Consent required": `inferenceVertexCredentialsFile`, `inferenceAnthropicGoogleCloudProjectId`, `inferenceAnthropicGoogleCloudWorkspaceId`, `inferenceFoundryResource`, `inferenceFoundryBaseUrl`, `inferenceFoundryTenantId` and `inferenceFoundryClientId`. If a bootstrap server (a server that returns configuration values to the app) delivers one of them, the user must approve the value before it applies, unless machine-scoped device management set that server's address. The `trustBootstrapDelivery` key overrides this default. Values that arrive through an MDM profile, the local configuration file or the Enterprise Admin Console apply with no approval.

**Decision.** Both teams receive their keys through an MDM profile. The project ID, the workspace ID and the Foundry resource name then need no user approval, and the Foundry API key travels by a route that supports it.